**Q: Ever since I put `API_TIMEOUT_MS=0` in my shell profile, every request in Claude Code fails with "Request timed out". Not some of them, all of them. What should I check?**

Check your Claude Code version first:

```bash
claude --version
```

If it's earlier than v2.1.305, you have two fixes. You can update Claude Code, or you can replace `0` with a positive value. `API_TIMEOUT_MS` is the request timeout in milliseconds, and its default is `600000`, which is 10 minutes:

```bash
export API_TIMEOUT_MS=600000
```

This advice covers the case where every request fails with that message while the variable is set to `0`.